Picture an async tool that is halfway through a build when threshold compaction (beta) summarizes a Claude API conversation. Your app discards everything before the `compaction` block, then submits the build's final `tool_result`. The API finds no call to pair that result with, and it rejects the request. The fix is to pass the block back while retaining all the earlier messages, even once the build has finished. This works with or without a summary in the block. The failure you avoid is the `unexpected tool_use_id` error.